Developer API key and Admin API key are names for two credentials with different jobs on Claude Platform. The Developer API key is a secret that code uses to call Claude; it is created in the Claude Console, and the SDK and the CLI read it from `ANTHROPIC_API_KEY`. The Admin API key is for managing an organization. Before creating a key, check which of the two jobs you need done.